Generating a full sales report in a retailer's analytics chat takes minutes. While the query runs, the conversation is frozen, because the app holds its next request until it has something to hand back to Claude.

Async tool calls on the Claude API address this wait. A `tool_result` block, which normally delivers a tool's output, can include an optional `status` field. Using it, the app answers Claude's call to a slow custom tool before that tool has finished, then delivers the actual report in a later `tool_result` block.

The first block for the call must still come immediately after the assistant message containing the `tool_use` block. The later block goes in a later message. Setting `status` is only part of the change: async tool calls define which values the field takes, and they place further requirements on the request and on the app's loop.